A single question followed by a single answer, with nothing changed in any system, gives a tool nothing to execute. The same holds when a user asks Claude to condense an article, render a message in another language, or explain a piece of general knowledge, since training already covers those tasks. In such cases a developer on the Claude API can leave out tool use, the mechanism by which Claude requests operations for code to run.